An in-house prompt playground has a slider labelled "tokens to spend on reasoning", added when the team used earlier Claude models. Its maintainer is adding Claude Mythos 5.2 to the model menu and wonders what number the slider should start at.

The slider belongs to a different mode. Extended thinking is the manual mode on earlier models, where the developer supplies a `budget_tokens` figure. Adaptive thinking hands that decision to the model, which chooses how much to think and is steered by the effort parameter. Claude Mythos 5.2, Claude Fable 5.2, Claude Opus 5.6 and Claude Sonnet 5.6 have adaptive thinking always on, and Claude Haiku 5.5 uses adaptive thinking too. For these models the playground should show an effort selector in place of the token slider. For Claude Mythos 5.2, which requires organization verification, the Claude API default is `high`.